An internal agent at etoro, part of the fleet that the trading and investing company built on Claude Code, delivered a missing capability on the day it was requested. Anthropic's etoro case study reports that a team asked for a capability that didn't exist yet and the agent shipped it the same day. The case study adds that the first automated monitoring sweep flagged 25 hidden issues before a single user noticed them.